A product marketer has three ideas for how her company's homepage could describe the product. Showing them to leadership usually means waiting on a data team, a writer and a designer, and the ideas go stale in the queue.

Joe Stych, Zapier's Head of Product Marketing, described the same bottleneck in Anthropic's Zapier customer Q&A and said Claude Cowork changed it. "I can query our product database, write messaging docs, and build landing pages in the same session," he said, adding that this work previously required coordinating across three different teams. He delegates first-draft homepage concepting to Cowork, which lets him put multiple positioning directions in front of leadership in minutes instead of days. By his account, that step used to need design handoffs before anyone could even evaluate a direction.